**Shares on member-owned plugins**

Shares determine who can use a Claude Enterprise plugin that lives in a member's personal marketplace. The owner creates them in claude.ai, sharing with every member, a group, or named members. The Plugins API can only read them:

```
GET /v1/organizations/plugins/{plugin_id}/shares
```

If the organization has switched off one kind of sharing in its claude.ai settings, shares of that kind are still listed but grant no access while the setting is off. The list gives no indication of that setting's state.